**Design note: rolling out Claude user profiles to existing customers**

*Goal.* Give every current end customer a user profile, so that Anthropic can attribute our Claude traffic to each one by its `uprof_` ID.

*Bulk registration.* Total count is no obstacle, since an organization may hold any number of profiles. The creation rate is the constraint. Exceeding it produces a `429` error with a `retry-after` header. We will ask our Anthropic account team to raise the limit before the bulk run begins.

*Granularity.* A company gets one profile, which stands for the company and not for whoever is typing. Where we can identify the person behind a request, we have the option of adding `metadata.user_id` to the Messages request. It lives in the request's `metadata` object and should not be confused with the `metadata` field on the profile.

*Surfaces.* Token counting, Message Batches and OpenAI SDK compatibility calls all take the `anthropic-user-profile-id` header in the same way as Messages. Our `/v1/chat/completions` path has to use the header, as a body-level `user_profile_id` is ignored there. The nightly batch job will be partitioned by customer, because a batch's header applies to all requests inside it. Amazon Bedrock traffic carries the ID in the request body. Claude Managed Agents sessions ignore these IDs.

*Acceptance check.* For Claude API traffic, and likewise for Claude Models on Google Cloud (Anthropic managed), we will query the usage endpoint of the beta Usage and Cost Analytics API over about one recent day, with `group_by[]=user_profile_id`, `limit=1000` and no `time_bucket_width`. After paging to the end, we compare `requests` in the `null` profile row against the sum over all rows.